**We're about to give a few people a custom role that manages Libraries. Does that affect plugin content scans at all?**

Yes. In claude.ai, a member whose custom role can manage **Libraries** can allow a plugin version whose content scan failed, just as an organization owner can. Once that happens, the Claude Enterprise Plugins API can report the scan as `completed` with `warn`, together with the failed scan's `reason`. No part of the response shows that the version was allowed. So if your tooling reads `content_scan`, a `warn` has two possible meanings: the scan produced a warning, or the scan failed and someone with that permission allowed the version.